Estimating the work for a furniture-assembly help app, a project lead budgets no time for token signing. She reasons that since users authorize through Claude, Anthropic must also be the party vouching for the app's servers.

Anthropic never plays that part. In Claude Platform OAuth, the identity provider is a service in your own infrastructure, and it has two duties. It signs short-lived JWTs for your back end, and it publishes its public keys as a JSON Web Key Set (JWKS). The back end presents those JWTs, called client assertions, to `auth.claude.com`, and their `iss` claim is your identity provider's issuer. The estimate needs a line for running this service, unless the app is a confidential client that authenticates with a client secret instead.

Because Claude Platform OAuth is in beta, behavior can change, and it might not be suitable for production use.